**Key access is not read access: a lesson from EFS storage roles**

Holding `kms:Decrypt` on a bucket's encryption key is one permission, and being allowed to read an object is another. Customer-owned storage for Enterprise Frontier Safeguards (EFS, in beta) shows the difference. Anthropic works in the customer's Amazon S3 bucket through seven IAM roles, and five of them illustrate how key rights and object rights combine.

Sealed Safety Data, the workspace data that EFS stores in the bucket, has a separate writer and reader. The `ingest` role writes it under `slab/` and `media/`, with `kms:GenerateDataKey` and `kms:Decrypt` on the bucket's KMS key. The `read` role has only `kms:Decrypt`, and it reads and lists `slab/`, `media/` and `slab-manifest/`.

The `transcripts` role has the same two key permissions as `ingest`. It writes Transcripts under `transcripts/` and may list and permanently delete their versions, yet it can't read a Transcript.

The `review` role, also granted `kms:GenerateDataKey` and `kms:Decrypt`, can't read a Transcript either. Its object rights vary by prefix:

| Prefix | Contents | What `review` does |
| --- | --- | --- |
| `review-cases/` | Safety Cases | Writes, reads, lists, permanently deletes |
| `review-summaries/` | Summaries | Writes, permanently deletes |
| `review-notices/` | Safety Notices | Writes, permanently deletes |
| `review-responses/` | Your team's responses | Reads and lists; can't write, change or delete |

At the opposite end is `media-erasure`, which has object rights without any key rights. Alone among the seven roles, it can do nothing with the KMS key. It lists `media/` and permanently deletes object versions there, and it does nothing else.